Memory store changes can vanish during cleanup of self-hosted Claude Managed Agents sessions. The loss happens when a session is deleted while its sandbox still has edits to memory stores that were never saved. To give the sandbox time to write them out, add one step ahead of the deletion: archive the session.